# Poll, subscribe or both: following an MCP task

A client of the Model Context Protocol (MCP) Tasks Extension holds a task handle for a tool call and needs to learn how the task ends. SEP-2663 (Final, Extensions Track, created 2026-04-27) offers the options below. It is preserved as a historical record, so consult the current specification for later changes.

**Poll.** The client calls `tasks/get` with the `taskId` until the status is terminal.

**Subscribe.** The client sends `subscriptions/listen` (see SEP-2575) and places the tasks it cares about in `params.notifications.taskIds`, an optional array of strings. The client must have declared the `io.modelcontextprotocol/tasks` capability. Servers are allowed, not required, to push updates.

**Do both.** A subscribed client MAY go on polling `tasks/get`, though it has no need to.

Subscribing alone loses no information, because each `notifications/tasks` message holds a complete `DetailedTask`, identical to the `tasks/get` response at that moment. A completed task arrives with its result:

```json
{
  "jsonrpc": "2.0",
  "method": "notifications/tasks",
  "params": {
    "taskId": "786512e2-9e0d-44bd-8f29-789f320fe840",
    "status": "completed",
    "createdAt": "2025-11-25T10:30:00Z",
    "lastUpdatedAt": "2025-11-25T10:50:00Z",
    "ttlMs": 60000,
    "pollIntervalMs": 5000,
    "result": {
      "content": [
        {
          "type": "text",
          "text": "Operation completed successfully."
        }
      ],
      "isError": false
    }
  }
}
```

A client that receives this notification already has the whole task state and the final result, so a follow-up `tasks/get` is unnecessary.